**Deciding whether a finished draft is ready to send**

Nadia, a nonprofit program director, has a polished donor update back from a delegated task. It reads well, and she is tempted to forward it to the board untouched.

A Claude Cowork deliverable should be read like a draft from someone trusted but not yet fully known, with discernment turned on. Three checks matter, especially the first few times:

- **Objective:** Does it meet the actual goal, or is it subtly different from what was asked for?
- **Accuracy:** Are the facts and figures correct against the source material?
- **Invention:** Does anything sound made up?

Nadia confirms that the update covers the literacy program she asked about and not the whole organization. She compares the enrollment figures with her records, and she looks twice at any detail she doesn't recognize before sending.